Clear evidence of causation, with other contributing factors ruled out, places an adverse event in the top tier of relatedness. Such an event follows administration of the study intervention in a plausible time frame, has no explanation in concurrent disease or in other drugs or chemicals, and should respond plausibly when the intervention is withdrawn, a step called dechallenge. It must also be pharmacologically or phenomenologically definitive, using a satisfactory rechallenge procedure where necessary. The five-category example scale in the NIH/FDA protocol template of the clinical-trial-protocol skill, in Anthropic's anthropics/healthcare repository, calls this category "Definitely Related".